**Writing your own summarization prompt for on-demand compaction**

By default the server supplies the prompt that tells the model how to summarize a conversation during on-demand compaction (Claude API, beta `compact-2026-09-04`). Custom `instructions` let an application shape the summary, for example around open tasks and decisions made so far.

**They replace, they do not extend.** Once `instructions` has a value, none of the server's summarization prompt remains. A blank value is treated as if the field had not been sent, so the server's prompt applies in that case.

**State the output rules yourself.** The compaction request runs under the conversation's `tools`, and the custom text is now the whole prompt, so it must ask for text only and for no tool call. A suitable value reads:

```text
Summarize the conversation so far. List open tasks, decisions taken and
files changed. Reply with text only. Do not call any tool.
```

This matters because a summarization call that does not yield a summary fails quietly. The status is 200, `content` is empty, no `compaction` block is present, and `stop_reason` reports how the summarization call ended. `tool_use` and `end_turn` (no text) are two of the possible values. The others are `max_tokens` for a cut-off summary, `model_context_window_exceeded` when the summarization prompt does not fit, and `refusal`.

**The summarizer's input does not shrink.** With custom `instructions` or without them, the on-demand summarizer sees the entire conversation, including earlier thinking. Threshold compaction behaves differently: on models with preserved thinking, giving it custom instructions leaves the earlier thinking out. A team that moves a custom prompt from threshold compaction to on-demand compaction on such a model can therefore expect the summarizer to have the earlier reasoning available.